**The default model in `inferenceModels`**

In `inferenceModels`, the first model in the list is the default model. Claude Desktop v5.1231.0 (2026-11-10) changed how it is used on third-party (3P) deployments: sessions and scheduled tasks that were saved on a model which `inferenceModels` doesn't list were made to run on this default model.